**Scanning, Groups and Skills conditions in Update Bundle Plugins**

Scanning, Groups and Skills are three conditions that a plugin must meet to be added to a Bundle with the Claude Tag API, a beta for Claude Enterprise organizations only.

* **Scanning:** content scanning isn't withholding the plugin.
* **Groups:** no group of members has an installation setting of its own for it.
* **Skills:** the organization hasn't turned skills off in claude.ai. Plugins that Anthropic publishes for Claude Tag skip this one.

Missing any of the three produces `400` with `plugin_not_available`.